**Frequently asked questions about context editing on Claude Platform**

*What does context editing do?*
It removes selected content from a conversation's history as that history gets longer. Two kinds of content can be cleared: tool results and the `thinking` blocks of earlier assistant turns.

*Is it only a way to save money?*
No. Lower cost and staying inside limits are two of the benefits, but the feature also serves to curate what Claude receives. Context is a finite resource whose returns diminish, and material that is no longer relevant degrades the model's focus. Context editing lets an application control that curation at runtime and at a fine grain.

*My chat application runs for hundreds of turns. Is context editing the first thing to reach for?*
Usually not. Server-side compaction is the primary strategy for long-running conversations in most use cases. Context editing suits the specific scenarios in which a developer needs closer control over exactly which content is cleared.

*Is the feature generally available?*
Context editing is in beta. A request enables it by carrying the beta header `context-management-2025-06-27`, which covers both tool result clearing and thinking block clearing.

*Can I use it outside the Claude API?*
Yes, with beta status on every platform. Besides the Claude API, it is offered on Amazon Bedrock, Amazon Bedrock (bedrock-runtime), Claude Platform on AWS, Microsoft Foundry, and Claude Models on Google Cloud in both the Anthropic managed and the Google managed forms.